**Q: Getting 429s when creating Zoom meetings through the API. Why, and what do I do?**

A 429 error means you have run into a rate limit, and meeting creation is limited more tightly than some other calls. According to the known-limitations reference in the Zoom plugin (partner-built, in Anthropic's knowledge-work-plugins repository), Zoom's create and update meeting endpoints are classed as "Heavy", which means stricter limits apply to them.

The reference gives two things to work with. Response headers show your remaining quota, so your code can read how much is left. For the 429 errors themselves, it says to implement exponential backoff, which means waiting progressively longer between retries instead of resending the request straight away.